A landscaping design app lets homeowners keep chatting while Claude runs a slow garden render. The developer appends each follow-up message to the end of the history, and the history then comes out wrong when new tool results are stored.

The app borrows this helper from Anthropic's Python tutorial for async tools on the Claude Messages API:

```python
def add_results(results: list[ToolResultBlockParam]) -> None:
    if last_results:
        messages.pop()
    for result in results:
        last_results[result["tool_use_id"]] = result
    messages.append({"role": "user", "content": list(last_results.values())})
```

`last_results` holds the results that no response from Claude has followed yet. The tutorial sends just one message from the user, at the start, so the helper expects only results in the last message and rebuilds that message from them.

To accept more messages, store the user's text apart from the results. Have the helper build every `user` message, and place the text after the tool results.